In "Zero Trust for AI agents" (May 27, 2026), Anthropic makes two points about existing defenses. On access control, the article says that traditional access controls won't prevent AI agents from misusing legitimate permissions. On monitoring, it says that organizations need to account for attacks designed to succeed through persistence rather than exploitation.